At a logistics firm, Samuel's MCP server hands route-planning jobs to a background queue that sometimes takes a while to confirm them. He dislikes holding up the exchange with the client just to wait for the queue.

The `notifications/tasks/created` notification in the Model Context Protocol proposal SEP-1686 (created 2025-10-20) fits this setup. It enables fire-and-forget processing: a server that dispatches work to a background system or queue can acknowledge the request immediately and send the notification once the background system confirms task creation. The initial request/response cycle is not blocked. Samuel's server accepts the request, submits the job to the queue, and sends `notifications/tasks/created` when the queue confirms, which tells the client that the task is ready for polling.

SEP-1686 preserves the design of the experimental tasks feature from the `2025-11-25` specification, and the draft specification moves tasks to the `io.modelcontextprotocol/tasks` extension.